Tomasz is drawing a data-flow diagram of his company's tooling. One box is labeled "tunnel secret," and he has penciled in an arrow to a database at Anthropic, assuming that is where the value is kept between requests.

The arrow is wrong. His tooling gets the secret from Reveal Tunnel Token in the Claude Admin API, `POST /v1/organizations/tunnels/{tunnel_id}/reveal_token`, which returns an MCP tunnel's current connection token. The value is fetched live on each call, and Anthropic does not store it. His diagram should show a live fetch per request, with no stored copy on Anthropic's side.

He should also mark the box as temporary. The endpoint is deprecated, is superseded by `/v1/tunnels` on the Claude API, and will be removed after a migration window.